Room codes in a hotel housekeeping app are three digits that must never begin with zero. The web form checks them with `\b(?!0)\d{3}\b`, and the developer pasted that expression into the schema sent to the Claude API.

It won't work with structured outputs, the feature that holds Claude's JSON to a schema. The `pattern` keyword lacks support for four regex features: word boundaries (`\b`, `\B`), lookahead and lookbehind assertions such as `(?=...)` and `(?!...)`, backreferences such as `\1` and `\2`, and complex `{n,m}` quantifiers with large ranges. The pasted expression uses two of them. Anchors and a character class express the same rule with supported pieces:

```json
{ "type": "string", "pattern": "^[1-9]\\d\\d$" }
```

A rule that truly depends on a backreference or lookaround belongs in the app's own validation code. Some rules and limits differ on Claude 5.5 and earlier models.